A team building an interactive fiction app wants a second model to take over when the first one doesn't deliver a turn of the story. They call Claude through Azure and planned to list a backup model in the request itself, leaving the switch to the server.

That mechanism is server-side fallback, configured with the `fallbacks` parameter, and Claude in Microsoft Foundry does not support it. The gap applies to Foundry as a whole, so moving from a deployment hosted on Azure to one hosted on Anthropic makes no difference.

The replacement on Foundry is the client-side fallback pattern, in which the application's own code handles falling back. The team should leave `fallbacks` out of its Foundry requests. Any model the app calls on Foundry is addressed by its deployment name in the `model` parameter.